An IT trainer has finished preparing a sample AI mail client on his laptop: repository cloned, dependencies installed, credentials filled in. Now he is staring at a terminal prompt, unsure how to launch the app or where its screen will appear.

Anthropic's Email Agent Demo, which is powered by Claude and the Claude Code SDK, is started from the `email-agent` folder with its `dev` script and viewed in a web browser. Either command works, the first with Bun and the second with npm:

```bash
bun run dev
# or npm run dev
```

Once it is running, he opens his browser to `http://localhost:3000`. The port to remember is 3000.

The demo has no authentication or multi-user support and should only be run locally on a personal machine, so he should keep it on his laptop and not host it for his trainees.